**A colleague told me raw data in the Zoom Video SDK for Windows has just two memory modes, stack and heap. Is that right?**

Your colleague is right. The enum that describes how memory is handled for raw data is `ZoomVideoSDKRawDataMemoryMode`, and the Windows API reference in the partner-built Zoom plugin (anthropics/knowledge-work-plugins) gives it two values:

```cpp
enum ZoomVideoSDKRawDataMemoryMode {
    ZoomVideoSDKRawDataMemoryModeStack,
    ZoomVideoSDKRawDataMemoryModeHeap
};
```

One spelling detail matters when you type them. `Stack` and `Heap` attach directly to the enum name without an underscore, giving `ZoomVideoSDKRawDataMemoryModeStack` and `ZoomVideoSDKRawDataMemoryModeHeap`. That differs from values such as `ZoomVideoSDKResolution_720P` in the same SDK, which put an underscore after the enum name.